**Questions and Answers: Claude Managed Agents and the Enterprise Perimeter**

*What did Anthropic say runs inside an enterprise's boundaries?*

Its May 19, 2026 announcement covered self-hosted sandboxes (public beta) and MCP tunnels (research preview). With these features, two things run within the enterprise's established boundaries and under its security and runtime controls: the sandbox in which a Claude Managed Agent executes tools, and the services that the agent reaches.

*What benefit does Anthropic claim for running the sandbox there?*

Anthropic says that the customer's network policies, audit logging and security tooling already exist inside the perimeter, and that files and repositories stay there.

*Do MCP tunnels require opening the firewall to inbound traffic?*

They do not. MCP tunnels link agents to Model Context Protocol (MCP) servers in a private network by way of a lightweight gateway that the customer deploys. That gateway opens a single outbound connection, so neither inbound firewall rules nor public endpoints are required.

*Is tunnel traffic encrypted?*

Traffic is encrypted end to end.

*Which companies did Anthropic name as using Managed Agents with a sandbox provider?*

Three appeared in the announcement. Rogo, an AI platform for institutional finance, was building an analyst agent on Vercel Sandbox so as to handle its proprietary data securely. Amplitude was building an internal tool on Cloudflare called Design Agent, meant for on-brand production UI and marketing design, for tighter observability and control. Clay's GTM engineering agent, Sculptor, autonomously built, tested and monitored workflows on Daytona.